**Q: How do I tell which firings of my Claude Managed Agents scheduled deployment failed, and why?**

Each firing is tracked as a deployment run, with an ID like `drun_…` and a `trigger_context:{type:"schedule"|"manual", scheduled_at}` that shows what triggered it. A successful run has a `session_id`. A failed run has an `error.type`, such as `environment_archived_error`, `agent_archived_error` or `session_rate_limited_error`.

List runs with the call below, and add the filter `has_error=true` to see only failures:

```
GET /v1/deployment_runs?deployment_id=…
```

Rate-limited triggers are recorded without an immediate retry. The deployment tries again at the next scheduled occurrence.